**Which Claude models can take over a refused request**

When a Claude model declines a request, another model can answer in its place. Claude Platform restricts the choice of that fallback model in two cases: when it is named in a `fallbacks` list on the request, and when a retry redeems fallback credit by sending a credit token. Both must use a permitted fallback model of the model originally requested. A retry that carries no token is unrestricted and may go to any model.

The permitted sets are:

| Requested model | Permitted fallback models |
| --- | --- |
| Claude Fable 5.2 | `claude-fable-5-1`, `claude-opus-5`, `claude-opus-4-8` |
| Claude Fable 5.1 | `claude-opus-5`, `claude-opus-4-8` |
| Claude Fable 5 | `claude-opus-5`, `claude-opus-4-8` |
| Claude Opus 5.6 | `claude-opus-5-5`, `claude-opus-5`, `claude-opus-4-8` |
| Claude Opus 5.5 | `claude-opus-5`, `claude-opus-4-8` |
| Claude Opus 5 | `claude-opus-4-8` |
| Claude Sonnet 5.6 | `claude-sonnet-5-5`, `claude-sonnet-5` |
| Claude Sonnet 5.5 | `claude-sonnet-5` |
| Claude Haiku 5.5 | None |

Fable models fall back to Opus models, and Claude Fable 5.2 can also use Claude Fable 5.1. Opus models fall back only to Opus models, and Sonnet models only to Sonnet models.

A list with several entries is not validated as a chain. Each entry is compared with the row of the requested model, and the previous entry's row plays no part. Access matters as well: a model that appears in the row but that you can't access is treated as not permitted.